**Logging whether a request ran code**

An aquarium-care app lets Claude run scripts to work out dosing amounts from tank volume. For a usage dashboard, the developer guesses that any slow reply must have involved a script. The guesses are unreliable.

The Claude API response reports this directly. Usage of the code execution tool appears as `code_execution_requests`, inside `server_tool_use`, within the `usage` object:

```json
{
  "usage": {
    "input_tokens": 105,
    "output_tokens": 239,
    "server_tool_use": {
      "code_execution_requests": 1
    }
  }
}
```

The dashboard can store `usage.server_tool_use.code_execution_requests` next to `input_tokens` and `output_tokens` for each response. Here the value is 1. The charge follows its own rule: code execution is free when `web_search_20260209` or `web_fetch_20260209` (or later) is in the request, and is otherwise billed by execution time.